**A Claude data download link that won't open**

An emailed link to data from a closed personal Claude account can fail because 24 hours have passed, because it was already used once, or because you aren't signed in to Claude with the matching email address. Support handles expired or unopenable links, and an organization Owner might have to make the request for you. The file contains no artifacts or originally uploaded files, and Claude for Teachers and FERPA-covered accounts never get the link. It is sent when an Enterprise domain claim's deadline passes without a choice, which closes and deletes the account and its data.